**Q: Writing tickets for the safety work on our Claude customer service bot. Is there a recommended list I can turn into a backlog?**

Anthropic's customer support agent guide names seven steps for strengthening a Claude chatbot's input and output guardrails:

1. **Reduce hallucination** by grounding responses with fact-checking mechanisms and citations.
2. **Cross-check information** against company policies and known facts.
3. **Avoid contractual commitments** that the agent isn't authorized to make.
4. **Mitigate jailbreaks** with methods such as harmlessness screens and input validation.
5. **Avoid mentioning competitors** by adding a competitor mention filter.
6. **Increase output consistency** so that style and character hold through long, complex interactions.
7. **Remove personally identifiable information (PII)** from responses, unless it is explicitly required and authorized.